**Xcode changes after the app integration exists**

*The integration is created in the Claude Console. What's left in Xcode?*

Two changes remain for Claude for Foundation Models, the beta Swift package used with Xcode 27 (beta). Select your app target, open **Signing & Capabilities**, and add the **App Attest** capability. Then copy the client ID from the integration's **Overview** tab in the Claude Console. It begins with `clid_`. Pass it to `.appAttest(clientID:)`:

```swift
let model = ClaudeLanguageModel(
  name: .sonnet5,
  auth: .appAttest(clientID: "clid_...")
)
let session = LanguageModelSession(model: model)
```

This example selects Claude Sonnet 5. Test it on a physical device, because the Simulator and hardware lacking a Secure Enclave can't complete App Attest.